When a large language model has evolved to steer its own processes and its own use of tools autonomously in order to complete complex tasks, the result is what Anthropic calls an AI agent in its guide "Building Effective AI Agents." For business readers the guide offers a comparison: a smart digital assistant that tackles complex business problems on its own, relying on tools linked to the organization's real systems.